**Package managers only versus None**

**Package managers only** and **None** are values of **Domain allowlist**, which an Owner sets in **Organization settings > Capabilities** on Claude Team and Enterprise plans. For Claude Science to use R or install packages in the cloud, the Owner turns on **Allow network egress** and, if the allowlist is **None**, switches it to **Package managers only**. To block cloud package installs, the Owner picks **None** and leaves package sites out of **Additional allowed domains**.